A developer building a virtual auction room needs to react when a seller begins or ends showing a screen. In the Zoom Video SDK for Web she finds two events that sound alike, and her handler fails because she checks the wrong field.

The two payloads have different shapes. `active-share-change` fires when someone starts or stops sharing and carries `{ state: 'Active' | 'Inactive', userId }`. `peer-share-state-change` fires when a peer's share state changes and carries `{ action: 'Start' | 'Stop', userId }`. Both identify the user, but one reports `state` and the other reports `action`.

The partner-built Zoom plugin's screen-share guide uses `active-share-change` to drive rendering:

```javascript
client.on('active-share-change', async (payload) => {
  const { state, userId } = payload;
  if (state === 'Active') {
    const element = await stream.attachShareView(userId);
    document.getElementById('share-container').appendChild(element);
  }
});
```